Every number on the Operations page of the morning-plant-pulse skill, part of the Claude for Manufacturing plugin, has to trace back to a row, and the skill counts one that cannot as a defect. Each row records an `id`, the `figure`, its `value` and `unit`, the `period`, the `source` and the `filter`. Where computation was impossible, the entry says `not computable`; a zero is never put in its place. Tables and prose alike quote from these rows, which the engine `pulse_compute.py` writes to `figures.csv`.